A developer whose admin has already prepared the Google Cloud project for Claude only has to ask that admin for the workspace ID, then move on to getting personal access. The ID, which begins with `wrkspc_`, is copied at the end of a process that opens with a Google Cloud Marketplace subscription. That process is the one-time project setup for Claude Models on Google Cloud (Anthropic managed), and it usually falls to an admin.